Keeping context over a long-running project is the job of memory systems, carrying out complex transformations is the job of function capabilities, and reaching many tools is done through open standards such as the Model Context Protocol (MCP). Working in combination, these three support successful code modernization. Anthropic's Code Modernization Playbook identifies them, under "Advanced features," as the essential technical components of an effective agentic coding solution.